**Bedrock direct path (Claude for M365)**

Bedrock direct is a connection path on which Claude's Office add-in authenticates via Microsoft Entra ID and calls Amazon Bedrock directly, without intermediaries. Its requirements are:

- An AWS account with Claude model access enabled in the target region.
- An IAM OIDC identity provider and an IAM role, configured to trust Microsoft Entra ID tokens.

Bedrock direct does not support AWS GovCloud (US) regions.